**I want my Claude agent to run every week. I assumed I'd have to host my own cron job that creates Managed Agents sessions. Is there something built in?**

There is. Claude Managed Agents (beta) has deployments, which fire sessions on a cron schedule. You describe the timing in the `schedule` field of the CreateDeployment request. It's an object with three fields: `type`, set to `cron`; `expression`, the cron expression; and `timezone`.

```json
"schedule": {
  "type": "cron",
  "expression": "0 20 * * 5",
  "timezone": "America/New_York"
}
```

This example is weekly: it fires on Fridays at 20:00 New York time. Send it together with the required `agent` and `environment_id`, and use `initial_events` for the message that tells the agent what to do.